Say an agent in a Claude Managed Agents session (beta) writes a chart to `/mnt/session/outputs/`, the session goes idle, and the C# client's first look at the files doesn't include the chart. A short delay can explain this: session files may need a few seconds after idle before they are listed. The remedy is a retry of the listing, which is `client.Beta.Files.List` called again with `ScopeID = session.ID` and `Betas = ["managed-agents-2026-04-01"]`.